**Decision guide: which science benchmark resembles your work?**

The Claude Academy course AI Fluency for Scientists (beta) describes four science benchmarks, which are standard tests given identically to every AI model. Each one tests something different, so start from the kind of task you care about.

**You want to know about expert knowledge.** Look at GPQA, a set of 448 multiple-choice questions covering biology, physics and chemistry. For reference, PhD-level experts reached 65% in their own field.

**Your days involve everyday biology research tasks.** LAB-Bench has over 2,400 multiple-choice questions. Answering them requires reading papers and figures, looking things up in databases, and working with DNA and protein sequences.

**You write research code.** SciCode asks the model to write code for 80 research problems from 16 fields, then runs that code against tests written by scientists.

**You analyze data.** BixBench has the model run over 50 real biology data analyses and answer nearly 300 questions about the results.

The course also has learners put the question to Claude. In their course chat they send this prompt:

```text
Which public AI benchmark is closest to my work? Give me the link. Tell me what it tests, describe one task without copying it, and list the parts of my work that it does not test.
```

The last clause asks Claude to name the parts of your work that even the closest benchmark leaves unmeasured.